**Deciding whether to trust a server before connecting Claude**

Who built a server and who hosts it are the questions to settle before linking it to Claude. The link should go ahead only when the organization or application behind the server is one the user trusts. The reason is its position: the server is the go-between for Claude and the outside application, and custom connectors can reach services unverified by Anthropic. The go-between in question is the remote MCP server, an internet-hosted server that uses the Model Context Protocol.